**`effort.level`**

`effort.level` in Claude Code's status line JSON is the reasoning effort set for the session: `low`, `medium`, `high`, `xhigh` or `max`. It does not reflect a level that a skill, a subagent or `ultrathink` set. If you pick a level the model doesn't support, the field shows the level Claude Code ran instead. A level you change appears even before it starts. When `CLAUDE_CODE_EFFORT_LEVEL` contains a level, that level is shown. The field is absent from the script's stdin data when the current model does not support the effort parameter.